What separates a specialist from a generalist is knowledge of a domain: the workflows its practitioners follow, the context they work in and the practices they consider best. Claude can receive that knowledge as reusable resources stored on a filesystem. A support team, for instance, could write down its triage workflow and product background once and make them available to a general-purpose Claude agent. Resources of this kind are known on Claude Platform as Agent Skills.